**Q: What's in a full K–2 literacy block from `k12-lesson-plan-creation`?**

The skill uses the full block, 60–80 minutes, only when the teacher asks for their whole block. Its typical arc has seven parts:

1. Phonological Awareness is oral only, with no print.
2. Phonics gives explicit phoneme-grapheme (sound-to-spelling) mapping with real and nonsense words.
3. Decodable Practice uses connected text with taught patterns and known high-frequency words.
4. Read-Aloud uses complex, content-rich text, nonfiction at least half the time.
5. Vocabulary & Discussion covers 2 Tier 2 words.
6. Shared Writing co-constructs 1–2 sentences.
7. The Exit Ticket has one word-reading item and one word-spelling item on the target pattern.